Mounting a memory store on a self-hosted Claude Managed Agents (beta) worker requires that the worker's operating system user can make directories inside `/mnt/memory`. Grant that by creating the path and transferring ownership to the user with `chown`; macOS hosts are prepared through their own procedure instead. Without this permission the mount fails, and the worker logs two phrases that identify the problem: `cannot create the memory store's folder` and `the worker host must make this mount path writable`.